**Q: Preview pages in the Code tab stopped loading content from some outside hosts, but local addresses work fine. We're a third-party deployment. What's blocking them?**

Look at `coworkEgressAllowedHosts`. For third-party deployments, Claude Desktop v6.6395.0 (2026-11-17) made Code-tab preview pages follow that host list while `builtinBrowserEnabled` is off, which is its default.

With any list other than `*`, even an empty one, content from unlisted hosts stops loading, and a notice says so. Loopback addresses always load, which explains why your local addresses still work. If the list is unset, nothing changes for preview pages. Add the hosts that your previews need to the list.